**How a model call from a proxied runner gets a token the API accepts**

A model call from a Claude Code self-hosted runner's session needs a token that the Anthropic API accepts directly, yet behind a proxy the runner and session hold tokens that work only through it. The token that the API accepts is added on the way, for model calls and requests to some other API routes. The component that does this is the self-hosted Agent Proxy, which keeps those runner and session tokens, called Anthropic tokens, in its memory.